"It's listed in the configuration, so why isn't it ticked off?" asks Elena, a solo general counsel, after setup shows a hollow circle next to one of her connectors.

The cold-start-interview skill of the corporate-legal plugin, in Anthropic's claude-for-legal GitHub repository, sets a strict rule for probing integrations. It tells Claude to report ✓ only if an MCP tool call, an actual call through the connector, succeeded. A connector that is configured but untested is to be marked ⚪, with a one-line how-to for confirming it.

The skill says never to report ✓ based on `.mcp.json` declarations alone, because "that misleads users into thinking something is wired up when it isn't." Elena's ⚪ means that the connector is configured but not yet tested. She can follow the one-line how-to, and `/corporate-legal:cold-start-interview --check-integrations` re-runs the check.